Tomasz, a freelance game scripter, keeps his coding assistant in a separate window on a second monitor. His complaint was that proposed changes covered up the request he was trying to read.

Claude Code 2.1.334 addressed this in the VS Code extension. A diff is the view of changed lines, and that release changed diffs to open beside the conversation so that they no longer hide the request.

The side-by-side layout has conditions. Claude must be alone in a window of its own, that window must be local, and it must be 800 px or wider. For Tomasz, this means keeping Claude by itself in its local window and dragging the window out to at least 800 px. With those conditions met, the diff appears next to the conversation.